# Flashcards: from a developer's need to the Claude API release that met it

Cover the answer, read the need, and recall the feature, its date and its beta status. All cards describe 2025 launches.

**Need:** Claude should consult current information from the web.
**Answer:** The web search tool, launched in the API on May 7, 2025.

**Need:** A request should reach a remote MCP server.
**Answer:** The MCP connector, launched in beta on May 22, 2025. It made the connection directly from the Messages API.

**Need:** Claude should run a calculation as real code.
**Answer:** The code execution tool, launched in beta on May 22, 2025, which ran Python in a secure, sandboxed environment. Version 2, in beta from September 2, 2025, replaced that Python-only tool with Bash command execution and direct file manipulation.

**Need:** A computer use agent should press the left mouse button, release it separately, triple-click, scroll, hold a key or pause.
**Answer:** `computer_20250124`, released on February 24, 2025. Its new command options included `left_mouse_down`, `left_mouse_up`, `triple_click`, `scroll`, `hold_key` and `wait`. The tool required the `computer-use-2025-01-24` beta header.

**Need:** A team with an OpenAI integration wants to test Claude models with few edits.
**Answer:** The OpenAI-compatible API endpoint, launched on February 27, 2025. The team changed only the model name, the base URL and the API key. Support covered core chat completions functionality.